# Troubleshooting: the Claude API answers 404 for my model ID

**Symptom.** A request to the Claude API fails with HTTP 404, the error type is `not_found_error`, and the message begins with `model: <id>`, where `<id>` is the model you asked for.

**What the response cannot tell you.** The same response is sent whether the model does not exist or your organization cannot use it. Callers without access to a model are not told whether it exists, so rereading the error will not separate the two cases.

**Possible causes of a 404.**

1. The model ID contains a typo.
2. The model ID has been retired.
3. The model exists but is not available to your organization.
4. The endpoint itself is invalid.

**Steps.**

Start by comparing the ID character by character with the models documentation. A dot in place of a hyphen is enough to break the request: `claude-sonnet-4.6` returns a 404 because the correct spelling is `claude-sonnet-4-6`. Aliases are valid too, so a value such as `claude-opus-5-6` is an acceptable thing to send.

Next, ask the API which models your organization can use:

```
GET /v1/models
```

Look for your ID in the result. This call answers the question that the 404 leaves open for practical purposes, namely whether the model is one that you can use.

If the spelling is right and the model is available to you, check the endpoint that the request was sent to, because an invalid API endpoint produces a 404 as well.